**Authenticating data controls API updates**

Data controls API updates need an access token belonging to a user or a service account that holds the admin role in the platform's Anthropic organization. This beta API changes the key and bucket settings on an end customer's user profile for Enterprise Frontier Safeguards (EFS), itself in beta, on Claude Models on Google Cloud (Google managed). Should the calls come back with a 404 error, the next step is to ask the Anthropic account team.